**Decision guide: where an instruction belongs in Claude Code**

Claude Code accepts instructions through several mechanisms. Anthropic's article "Steering Claude Code: when to use CLAUDE.md, skills, hooks, and subagents", dated June 18, 2026, gives advice for choosing among them. Four questions sort many common cases.

1. **Is it a fact Claude should hold all the time?** If so, it goes in CLAUDE.md, the instruction file whose root version loads at session start and stays in context for the whole session. The article's examples are build commands, monorepo layout and team conventions.

2. **Is it a procedure with many steps?** The article treats a 30-line procedure in CLAUDE.md as misplaced and says that procedures belong in skills. A skill's name and description load at session start, while its full body loads only when the skill is invoked. A deployment runbook or a security review checklist should therefore live in `.claude/skills/`.

3. **Does it apply only to certain files?** A rule is a specific constraint or convention. When one matters only for `src/api/**`, scoping it with `paths:` keeps it out of context during unrelated work.

4. **Do other people or other projects need the same setup?** Once a few customizations are working, many of them can be bundled as a plugin. The article names skills, subagents (isolated assistants for side tasks), hooks (handlers that fire on lifecycle events) and output styles (files that inject instructions into the system prompt). The plugin shares a coherent setup across teammates or projects.